Motion Creative Analytics is a plugin listed in the Claude marketplace, at claude.com/marketplace/plugins/motion. It connects Claude to a user's Meta ad data. The plugin's tagline names two things that it analyzes: "Analyze your Meta ad creative & competitor ad libraries". One side of the work is the user's own ad creative on Meta, and the other is the ad libraries of competitors.